`client.messages.stream` is the Anthropic Python SDK method for streaming a response that uses extended thinking. It is opened in a `with` statement, and it takes the same `thinking` and `output_config` parameters as a non-streaming `client.messages.create` call. For Claude Sonnet 5.5, reasoning text arrives in `thinking_delta` deltas and answer text in `text_delta` deltas:

```python
with client.messages.stream(
    model="claude-sonnet-5-5",
    max_tokens=16000,
    thinking={"type": "adaptive", "display": "summarized"},
    output_config={"effort": "xhigh"},
    messages=messages,
) as stream:
    for event in stream:
        if event.type == "content_block_delta":
            if event.delta.type == "thinking_delta":
                print(event.delta.thinking, end="", flush=True)
            elif event.delta.type == "text_delta":
                print(event.delta.text, end="", flush=True)
```